**Troubleshooting: lead and CRM questions in Claude Tag**

*You want to ask Claude Tag about campaign leads in Slack and don't know whether the channel can reach the CRM.*

A lead is a prospect record in a CRM, created when someone responds to a campaign. Reading such records takes a go-to-market connection, for example HubSpot or Salesforce, which lets Claude read contacts, leads and deals. Check the channel with:

```text
@Claude what can you access from this channel?
```

When the CRM is not among the connections, ask an admin to add it.

*The channel keeps debating whether a campaign's leads are moving.*

Put the question to the CRM records themselves:

```text
@Claude compare the leads the June campaign created against the ones that reached a queue, and post which ones stalled and at what stage.
```

Claude's reply lists the stalled records along with the stage where each one stopped.

*You have unowned leads and no sense of which to pursue first.*

Add the waiting time to the request:

```text
@Claude which leads from last month's webinar campaign still have no owner, and how long has each been waiting?
```

The wait for each lead shows which one to chase first.

*You expected a prompt to assign an owner or edit a lead in HubSpot.*

The HubSpot connection in Claude Tag is created with read scopes. Prompts pull records from HubSpot and don't change them, so these requests return lists and leave the leads as they were.